**Timeline: the first three phases of an S&P Global earnings preview**

The `earnings-preview-single` skill belongs to the partner-built S&P Global plugin in the anthropics/financial-services repository. It directs Claude to produce a 4-5 page HTML earnings preview for one company, and its opening phases run in this order.

**Phase 1, Company Profile & Setup.** Claude parses a single ticker from `$ARGUMENTS`, creates a working directory with `mkdir -p /tmp/earnings-preview`, and calls `get_latest()` to establish the current reporting period. Three lookups follow: `get_info_from_identifiers` for market cap and industry, `get_company_summary_from_identifiers` for the business description, and `get_next_earnings_from_identifiers` for the upcoming earnings date and fiscal quarter name.

**Phase 2, Earnings Transcript Analysis.** This phase is mandatory and has to be complete before any writing starts. The call `get_latest_earnings_from_identifiers` returns the `key_dev_id` that identifies the most recent completed earnings call, and `get_transcript_from_key_dev_id` uses it to fetch the transcript. Along with verbatim quotes, Claude records management's quantitative guidance (a range or point estimate), key drivers backed by data points, headwinds and risks with quantification if available, the themes of the analyst Q&A, and a synthesis of themes to watch next quarter. These go into `transcript-extracts.txt`.

**Phase 3, Competitor Analysis.** Claude calls `get_competitors_from_identifiers` with `competitor_source="all"` and picks the 5-7 most relevant public competitors. For the company and each of those peers it collects the last 12 months of prices (`get_prices_from_identifiers`, `periodicity="day"`), eight quarters of diluted earnings per share (`get_financial_line_item_from_identifiers` for `diluted_eps`, `period_type="quarterly"`, `num_periods=8`), and the latest market cap (`get_capitalization_from_identifiers`, `capitalization="market_cap"`).

**Deferred to Phase 6, Verification.** No price-to-earnings (P/E) ratio or stock return is calculated while Phase 3 is gathering data. That arithmetic waits for Phase 6, which reads the raw files from disk.